A backend developer is wiring his company's HTTP tool server into Claude Code. He wants the address to be overridable and the key kept out of the repository, and so far he has pasted the key in and removed it before each commit.

Claude Code expands environment variables in `.mcp.json`, the shared project file for MCP (Model Context Protocol) servers, so the entry can hold references:

```json
{
  "mcpServers": {
    "api-server": {
      "type": "http",
      "url": "${API_BASE_URL:-https://api.example.com}/mcp",
      "headers": {
        "Authorization": "Bearer ${API_KEY}"
      }
    }
  }
}
```

The URL is whatever `API_BASE_URL` holds with `/mcp` appended, falling back to `https://api.example.com` when that variable is unset. The bearer token comes from `API_KEY`, which has no default here, so he must set it. Setting `API_BASE_URL` to an empty string would not select the default; it has to be unset.